Before writing any code for a museum-shop gift recommender, a tester wants to send one request by hand from a desktop API client. The tool's AWS signing form asks for keys, a region and a "service name", and he is about to guess `claude`.

The correct entry is `aws-external-anthropic`. Claude Platform on AWS, which Anthropic operates through AWS infrastructure, signs requests with SigV4 (AWS's request-signing scheme) under that service name. The string is easy to recover, because it also opens the endpoint hostname:

```
Endpoint:      https://aws-external-anthropic.{region}.api.aws/v1/...
Service name:  aws-external-anthropic
```

For the application itself, the SDK client is the simpler path. In Python, `AnthropicAWS()` resolves AWS credentials through the standard chain and its requests are SigV4-signed. For cases where SigV4 isn't practical, short-term API keys lasting at most 12 hours are also supported.